**Simple compaction**

Simple compaction sends the summary plus the new turn and replays nothing older. On Claude models with preserved thinking, where each thinking block must match the history that produced it, this leaves no earlier thinking in the request to mismatch. It can replace keep-tail compaction (recent turns kept verbatim) or background compaction (summary swapped in later), both of which fail the check. Server-side compaction or context editing is the other replacement, where the product can use them.